While adding reuse of repeated prompt text to a board game rules helper, a developer starts tagging every chapter of the rulebook separately, assuming the Claude API needs a marker on each piece it should remember.

That much tagging is unnecessary. In Claude prompt caching, a breakpoint is a content block carrying `cache_control`, and one breakpoint at the end of the static content can be sufficient. Automatic prefix checking then locates the longest prefix that an earlier request already wrote to the cache.

```json
"system": [
  { "type": "text", "text": "<chapter 1: setup>" },
  { "type": "text", "text": "<chapter 2: turns>" },
  {
    "type": "text",
    "text": "<chapter 3: scoring>",
    "cache_control": { "type": "ephemeral" }
  }
]
```

The first request writes one entry covering all three chapters. Later requests with the same prefix match that entry and read it. A request allows at most 4 breakpoints anyway, so a marker per chapter would not scale to a long rulebook.